Claude Duet, Anthropic's research preview of Claude that you message like a person, has three access requirements. First, you need a Pro, Max, or Ultra plan. Second, your Claude account must be in the US, India, Indonesia, Brazil, or Japan. Third, you need an invitation, which can come from the waitlist or from someone who already uses Claude Duet. Enterprise plans don't include Claude Duet yet, although Anthropic plans to bring it to those plans later.